# Troubleshooting: An Update Agent Call Copied from Another Platform to Google Cloud (Anthropic Managed)

**Situation.** A curl command for Update Agent, the Managed Agents beta endpoint that edits an agent, was adapted from the direct Claude API or from Claude Platform on AWS and does not work on Google Cloud (Anthropic managed). Compare it with this reference call:

```bash
curl https://claude.googleapis.com/v1/projects/$ANTHROPIC_GOOGLE_CLOUD_PROJECT/locations/global/workspaces/$ANTHROPIC_GOOGLE_CLOUD_WORKSPACE_ID/invoke/v1/agents/$AGENT_ID \
    -H 'Content-Type: application/json' \
    -H 'anthropic-version: 2026-10-21' \
    -H 'anthropic-beta: managed-agents-2026-04-01' \
    -H "Authorization: Bearer $(gcloud auth application-default print-access-token)" \
    -d '{"description": "updated", "version": 1}'
```

**Which token follows `Bearer`?** The direct API and Google Cloud both use an `Authorization: Bearer` header, so a leftover `$ANTHROPIC_API_KEY` is easy to overlook. Google Cloud takes an application-default access token, printed by `gcloud auth application-default print-access-token`.

**Where is the workspace named?** A command copied from AWS may still carry an `anthropic-workspace-id` header. The Google Cloud call has no such header; the project and the workspace ID are both segments of the path.

**Is the path complete?** The location segment should read `locations/global`, and `/invoke` should sit directly before `/v1/agents/$AGENT_ID`.

**Does the body need rewriting?** The platform is not a reason to change it, because the JSON payload is identical across the direct API, AWS and Google Cloud forms. One value is still worth checking: a supplied `version` that differs from the server's current version makes the request fail. Fetch the current number from a retrieve response, or omit `version` to apply the update unconditionally.